**Waiting on a spinner, worried about a half-finished setup**

A university's systems administrator, Hana, is connecting her department's token-checking service to Claude in Slack. She wants Anthropic's console to test it first, and she wonders whether a failure would leave a broken entry to clean up.

Claude Tag's connection check does this test. It is run by the console when a gateway (the service between Claude and internal systems) is connected, and it confirms that the gateway checks that tokens belong to her organization.

In the **Connect a gateway** dialog, Hana leaves the **Run the check** option selected and clicks **Run check and connect**. The check can take up to a minute, so a wait of forty seconds is within range. If it fails, nothing is registered, so no entry is left behind, and she can fix the gateway before connecting it.